**Repeated "cannot be safely resolved" block on one file in Claude Code**

The "path is spelled in a form that cannot be safely resolved" block comes from Claude Code's worktree-isolation guard, which stops writes in a worktree-isolated session from reaching the shared checkout. Claude normally retries with a direct path. If the block keeps returning for the same file, the likely cause is a committed symlink whose target contains `..`, such as:

```text
docs/current -> ../README.md
```

Ask Claude to edit the target file by its real path and not through the link.